Priya manages a garden supply store and has ten minutes before a staff meeting. She asks her back-office assistant why conversion slipped, and she needs one point to act on that she can also defend if someone challenges it. Anthropic's anthropics/commerce-agents repository sets that standard for its merchant agent, the Claude-based agent that staff use to run the back office. Its `performance-insights` skill states the aim directly: "Give the operator a takeaway they can act on, the figure behind it, and the comparison it rests on, and say which reads it came from." Here the operator is Priya, and the reads are the tool calls that fetched the data. An answer that meets this aim gives her the conclusion, its number, the baseline it was measured against, and where the number came from.